**We run several Sender Profiles in Sent. I'm guessing that with the connector Claude can handle all of it, including submitting the required documents?**

Not the documents. According to the Sent listing in the Claude marketplace, required documents are submitted in the Sent dashboard. The listing says that the connector can create, list, view, update and delete the Sender Profiles of your organization, and that it can check channel readiness for each profile. The tools shown in the listing for this area include `sender_profiles.list` and `sender_profiles.get`. Creating a profile can claim a phone number and incur registration fees, and deleting one can disconnect WhatsApp and release its numbers.